Hiding a database password from Claude Code's sandboxed commands does not require replacing the full connection string. A regular expression can capture just the password between the colon and the `@` sign, and a fallback can remove the variable altogether if that expression finds no match, instead of the default of passing it through unmasked. Those two jobs belong to `extract` and `onExtractNoMatch` in this `sandbox.credentials.envVars` entry for `DATABASE_URL`:

```json
{"name": "DATABASE_URL", "mode": "mask", "extract": "://[^:]+:([^@]+)@", "onExtractNoMatch": "deny"}
```